Lovable, the app building platform powered by Claude, sets up a production-ready backend automatically, according to its Claude Marketplace listing. The listing names four parts of that backend: scalable databases, secure login, file uploads and live updates. It also says that users can add AI features such as chat, image generation and text analysis in minutes.